The iOS Video SDK skill in the Zoom plugin for Claude lays out a primary implementation path of five steps. First, the backend generates a short-lived Video SDK token. Second, the app initializes the Video SDK and registers delegates, the objects that receive SDK events. Third, the app joins the session with a user identity and the token. Fourth, it maps participant and media delegate events to UI state. Fifth, it handles leave or disconnect with explicit cleanup.